**What a Claude Code cloud environment configures**

A cloud environment is where a Claude Code cloud session runs, and every cloud session has one. It can be configured in four ways:

- Allow or deny network access.
- Set environment variables for the session.
- Store network secrets, which keep an API key outside the session.
- Run a setup script before Claude starts working.